Comparing tractor quotes, a farm cooperative's purchasing tool sends Claude two dealer offers and a background note about the farm's fields. The developer wants references into the offers only, so the plan is to switch sourcing on for those two and leave it off for the note. One offer also has a photo of a spec plate.

The citations feature of the Claude API doesn't allow that split. It is switched on by setting `citations.enabled=true` on each document block, and a request can't mix documents that have citations enabled with documents that don't. If the field note is sent as a document, it needs the setting too:

```python
"citations": {"enabled": True}
```

The photo hits a separate limit. Claude can cite text but not images, so the picture of the spec plate can't serve as a cited source.